**Tracing coverage with async tools**

*Claude Managed Agents. Async tools on. OpenTelemetry: full coverage or gaps?*

OpenTelemetry spans are supported in sessions with async tools, with two gaps. First, a script gets no span, even though it can make tool calls. Second, a call that has no event gets no span either.

So a trace doesn't show the script itself, and counting spans won't give you a complete count of calls when some of them had no event. A missing span in either case is expected behavior. A call that the API runs and that does have a span appears as a child of the turn span in which it runs. Claude Managed Agents is in beta and uses the `managed-agents-2026-04-01` header.